A retired pharmacist keeps Claude open most of the day for letters and household planning. She also sets money aside for charity in a Daffy account, and she would like to check on that money without leaving the conversation she is already in.

Daffy MCP is the plugin for this. It is listed in the Claude marketplace under the line "Check your Daffy fund, donations and charities". Daffy is a donor-advised fund, which the listing describes as one account for all of a person's giving. The pharmacist opens the Daffy MCP page at claude.com/marketplace/plugins/daffy-mcp and selects "Add to Claude". She can then ask about her fund, her past donations and the charities she is considering from within Claude. She needs a Daffy account to do so, and the plugin is available to Daffy members in the US.